**Dropping a hand-made results fetcher**

Dmitri runs data processing for a market research firm in Java. On version 0.1.0-alpha.7 of Anthropic's Java library, he fetches finished output with his own HTTP code, and he has seen trouble when passing a received message back into a new request.

Version 0.1.0-alpha.9 of the Anthropic Java SDK, released on 2025-01-22, brought two client changes that fit. It added support for the results endpoint, so the SDK client itself could call it. It also made message roundtripping more robust; roundtripping means taking a message that came from the API and sending it back in.

Dmitri upgrades to 0.1.0-alpha.9, which listed no breaking changes. If he goes one step further to 0.1.0-alpha.10 (2025-01-29), he faces a breaking change to union variant method and variable names.